Does letting an agent browse also open the internet to everything else in its workspace? A developer building a wine-auction tracker on Claude Managed Agents asks this before launch. The answer depends on the networking mode of the environment, which in the Python SDK is created with `client.beta.environments.create`.

In `limited` mode, the `web_search` and `web_fetch` tools reach only the hosts named in `allowed_hosts`. Each named host is also open to the sandbox the agent works in, so listing an auction house opens it to more than the two tools.

In `unrestricted` mode, the whole sandbox gets full egress, meaning unrestricted outbound network access, and the web tools are only one part of that. Anyone who picks `unrestricted` should keep secrets and sensitive files out of the sandbox. Since the tracker follows a handful of known auction houses, `limited` with those hosts listed covers it.